Two rules in the support-desk example app of anthropics/single-agent-loop-kit were guarded by prompt text alone, according to the as-tool run's plan of 2026-10-09. Customers' full addresses stayed hidden only while `account.md` and `router.md` both said so, since `get_account` and `update_shipping_address` return the whole address. Returns were limited to cases where `check_return_eligibility` gave `eligible: true` only because `returns.md` demanded it, as `create_return` makes no such check. `PLAN.md` files both under the heading "Hard limits that belong in a tool".